**A conversation while onboarding a Go developer to an agent project**

Priya had inherited a Go service built on Claude Managed Agents (beta, header `managed-agents-2026-04-01`), whose cloud sandbox used `limited` networking. She asked Tomás whether the Claude API's restrictions on limited sandboxes touched it.

"Start with `AllowedHosts`," he said. "That's the Go and C# spelling of `allowed_hosts`, and Java and PHP use `allowedHosts`. The restrictions apply when it lets sandbox code reach `api.anthropic.com` and that code calls the Claude API."

The host was reachable, so she listed what ran inside: a self-hosted worker, a helper that updated deployments, and a step that redeemed a fallback credit.

"All three are cases where the restrictions matter," Tomás said. "So are creating or updating agents, sessions, or environments, saving vault credentials or changing memory stores with API calls, and using a key or token from another Claude organization."

Priya pointed out that the agent relied on a mounted memory store. Tomás told her it would keep working, because the memory store restrictions cover only Claude API calls.

She then found one script holding a partner organization's key, and suggested giving it a key from their own organization, the one running the session.

"Don't do that," he said. "Another organization's key shouldn't be replaced with an API key or access token from the session's organization. Find the affected calls and move them out of the sandbox. If one can't move, check whether we can trust the organization that owns its credential."

Priya opened tickets to move the worker, the deployment updates, the credit redemption, and the partner call, and left the mounted store as it was.